After a cleanup removed a large Claude Code agent proxy profile (a named, reusable bundle of access policy), a network administrator needs to list the destinations and rules that disappeared with it. A total alone does not help her rebuild them.

The Compliance API feed at `GET /v1/compliance/activities` records them one by one. Each destination deleted together with the profile emits its own `ccr_agent_proxy_destination_deleted` activity, and each rule emits its own `ccr_agent_proxy_rule_deleted` activity. Both kinds have `deleted_with_profile` set, which separates them from other deletions.

```
GET /v1/compliance/activities?activity_types[]=ccr_agent_proxy_destination_deleted&activity_types[]=ccr_agent_proxy_rule_deleted
```

Each kind is capped at 100 activities per profile deletion. If her profile held 140 rules, at most 100 rule activities appear. She can compare what she finds with the best-effort `deleted_rule_count` and `deleted_destination_count` on the `ccr_agent_proxy_profile_deleted` activity.